To adapt content to a particular pitch deck template, keep that template's own choices in four respects. Its section names are used where they differ from the general guidance; its fonts, colors and bullet styles are reused; its sections stay in their order unless rearranging is necessary; and text and data fit their designated areas with no overflow. These four rules, covering following the template and its style, structure and spacing, come from the Content Mapping Reference (`slide-templates.md`) in the Pitch Agent plugin's pitch-deck skill, published in Anthropic's financial-services repository.